**Q: Our incident channel is noisy, with bots and people dropping emoji all over. How does the On-Call Kit tell whether somebody really picked up an urgent finding, and what if nobody did?**

The `ONCALL.md` policy in Anthropic's On-Call Kit defines acknowledgment narrowly. It must be an explicit affirmative from a person: "ack", "on it", or a reaction the team has designated for the purpose. Bot posts, alert traffic and passive emoji don't count.

If a page-severity finding, meaning one serious enough to page a human, gets no such acknowledgment within the number of minutes your team set, it escalates to the next handle up the ladder. The policy allows that exactly once: "One escalation only — never a loop."